Elliot wrote an onboarding script that pipes Claude Code's list of tool servers into `grep` after a repository is cloned. Following an update, the server defined in the repository appeared with a pause symbol where he expected a connection.

This was an intended change in Claude Code 2.1.154, released May 28, 2026. Earlier, when output was piped, `claude mcp list` and `claude mcp get` auto-approved and connected to MCP servers from `.mcp.json` that had not been approved. From 2.1.154 the two commands showed such servers as `⏸ Pending approval` instead.

Elliot's script could use the label to report which servers were still waiting:

```bash
claude mcp list | grep "Pending approval"
```

Piping the output of either command no longer approved an `.mcp.json` server as a side effect, so the script could not count on it to connect one.